A translation bureau runs three products on Claude, each in its own workspace. Before giving a subcontractor's build job one of the existing keys, the tech lead wants to know whether that key is confined to a single product or reaches further.

The answer is in the `scope` field that Anthropic's Admin API includes on every API key. It shows where the key can work:

- `{"type": "workspace", "workspace_id": "wrkspc_..."}` means the key is scoped to that one workspace.
- `{"type": "organization"}` means the key is scoped to the organization and can work in several workspaces.

The lead calls `client.organization.api_keys.list()` in the Python SDK and reads `scope` on the key in question. The call should omit `workspace_id`, because organization-scoped keys are not returned under any workspace filter. `scope` differs from the neighboring `principal` field, which names the identity the key acts as.